**The channel rule for picking up top-level posts in Claude Tag**

```text
@Claude remember for this channel: treat every top-level post as a task and pick it up without waiting for a mention.
```

This prompt saves a rule to Claude Tag's memory for a Slack channel. Claude already responds to untagged posts when it judges a reply is warranted, and it weighs the saved rule in that judgment, so teammates need not remember to tag Claude on posts with a concrete ask. The rule is not a guarantee: Claude may not respond if a post specifies no need or a teammate has already claimed the task.